**What details does the Claude API give about each member of an organization? I'd like to show when people joined.**

The join time is included. Every entry in the `data` array from the beta List Users endpoint, `GET /v1/organizations/users`, is a `BetaOrganizationUser` object with six fields. The `added_at` field is an RFC 3339 datetime string for when the user joined the organization. The others are `type` (always `"user"`), `id`, `email`, `name` and `role`, which is the user's organization role.

```json
{
  "id": "user_01WxYzAbCdEfGhJkMnPqRsTu",
  "added_at": "2024-10-30T23:58:27.427722Z",
  "email": "user@example.com",
  "name": "Jane Doe",
  "role": "admin",
  "type": "user"
}
```

In this example, Jane Doe is an admin who joined on October 30, 2024.